The `scapegoat` component of the Scapegoat plugin for Claude holds every change to the owner's standard, so that the same nitpick is never said twice. According to the plugin's marketplace listing, it runs each task through eight gates in a fixed order. The first seven gates are mandate, evidence, precedent, proof, substance, ripples and diff.